A user who wants Claude to give a task a new name, rewrite its note, put it on a schedule, attach a reminder, shift it to another list, add a star or mark it as done can have all of these handled through one connector. The same connector also lets Claude create tasks in the first place. It is the connector for Taskaid, the personal task management and day planning workspace listed in the Claude marketplace.